**Zoom Phone granular scopes: the Sites and Users groups**

Anthropic's knowledge-work-plugins repository contains a Zoom plugin under `partner-built/zoom-plugin`. Among its OAuth references is the file `skills/oauth/references/granular-scopes.md`, which pairs Zoom API endpoints with the granular OAuth scopes they use and credits developers.zoom.us/docs/integrations/oauth-scopes-granular/ for its content. Two of its Zoom Phone tables are titled Sites and Users.

A scope in these tables reads as a product (`phone`), an action, a resource and, in many cases, a final suffix of `:admin` or `:master`. A scope with no such ending is called unsuffixed here.

The Sites table is uniform. Every endpoint in it lists one `:admin` scope and one `:master` scope, and none lists an unsuffixed form. The five endpoints for the site itself show the pattern:

| Endpoint | Scope before the suffix |
|---|---|
| Create a phone site | `phone:write:site` |
| Get phone site details | `phone:read:site` |
| Update phone site details | `phone:update:site` |
| Delete a phone site | `phone:delete:site` |
| List phone sites | `phone:read:list_sites` |

A complete scope therefore looks like `phone:read:list_sites:admin` or `phone:delete:site:master`.

The Users table is mixed. Endpoints that concern a user's profile, profile settings, calling plan, shared access setting or customized outbound caller ID numbers each have three forms: unsuffixed, `:admin` and `:master`. Endpoints for listing phone users, for batch operations and for user policy follow the Sites pattern instead and appear only with `:admin` or `:master`.